# Two reference pages for one wrapper

A freelance mobile developer named Tomás wants the complete list of methods and types for the library that puts Zoom meetings inside his client's cross-platform app. The package's README names one page for that list, yet a colleague has sent him a link to a differently named page.

The Zoom partner-built plugin in the anthropics/knowledge-work-plugins repository describes this mismatch in its React Native Meeting SDK troubleshooting notes. According to those notes, the package README references `react-native/annotated.html` for the full API list, while the current typed reference entrypoint is `modules.html`. The notes treat the difference as a documentation routing inconsistency across versions.

For Tomás, the current typed reference therefore begins at `modules.html`. The `annotated.html` path is simply the one that the package README still gives for the full API list of Zoom's React Native Meeting SDK wrapper.